**Worked Example: Sizing Up Competitors with AdWhispr Ads**

Suppose the owner of an online store wants to study rival advertising before planning her own. She adds AdWhispr Ads, a plugin from the Claude marketplace. It includes a free tier and has no API keys to manage.

She begins with a prompt that the plugin's listing suggests: "Who has the best ads in my niche?" The listing says AdWhispr finds verified competitors, meaning ones actually running ads in the niche right now, and `find_competitors` is one of its tools.

One brand interests her in particular. AdWhispr can ingest any brand's entire public ad library from Meta and TikTok, so she asks for that brand's ads. The brand-related tools include `add_brand`, `get_brand_ads`, `get_brand_stats`, and `compare_brands`.

Next she requests a competitive brief, a report that the plugin can generate on any brand; the tool list includes `generate_brief`. A full brief covers five things:

- the longevity curve
- the top hooks
- the longest-running winners
- the format mix
- a positioning verdict

The brief comes with a downloadable PDF.

Other tools have names that point to her own business: `get_my_brand` and `clear_my_brand` for the brand, `add_product`, `list_my_products`, and `remove_product` for products, and `list_my_creatives` for creatives.

If she later decides to advertise, the listing's second sample prompt shows how such a request can be phrased: "Launch a Google Search campaign for my store at $20/day."